**There's a row of small buttons and labels in the Claude Code prompt box in VS Code, and I'm nervous about clicking things at random. What do they each do?**

These controls in the prompt box of the Claude Code VS Code extension work as follows:

- **+** attaches a file.
- **/** opens the command menu, where you run commands, change settings, or switch accounts.
- The model name lets you pick a different model and adjust how much it thinks.
- The mode name, for instance **Auto**, is where you choose when Claude asks for permission.
- The arrow sends your prompt.

To change accounts, then, you go through **/**, and to change how often Claude checks with you, you click the mode name.